**Planning memo: our remaining 4.x Claude models**

Our Claude API workloads still call several 4.x-generation models, and the team asked whether they need to move now. Five 4.x models remain current with Active status. Four of them, `claude-opus-4-8`, `claude-opus-4-7`, `claude-opus-4-6` and `claude-sonnet-4-6`, have a 1M-token context window and a 128K max output. The fifth, `claude-haiku-4-5`, stops at 200K tokens of context and 64K tokens of output. The context window is how much input a model accepts, and max output is the most it can return.

**Token limits give no reason to move the Opus and Sonnet jobs.** Every current Fable, Mythos, Opus and Sonnet model shares the 1M and 128K figures, as does Claude Haiku 5.5. A job that goes from Claude Opus 4.7 to Claude Opus 5.6 keeps the same ceilings, so that upgrade has to be justified on other grounds.

**Token limits do matter for the Haiku job.** Claude Haiku 4.5 is the only current model with smaller limits. Our log summarizer now sends inputs near 250K tokens, which is beyond its 200K window. Claude Haiku 5.5 (`claude-haiku-5-5`) keeps the job in the same family with 1M context and 128K output.

**Candidates for evaluation.** The highest-numbered current model in each family is:

| Family | Model | Alias |
|---|---|---|
| Opus | Claude Opus 5.6 | `claude-opus-5-6` |
| Sonnet | Claude Sonnet 5.6 | `claude-sonnet-5-6` |
| Haiku | Claude Haiku 5.5 | `claude-haiku-5-5` |
| Fable | Claude Fable 5.2 | `claude-fable-5-2` |
| Mythos | Claude Mythos 5.2 | `claude-mythos-5-2` (verified organizations only) |

We propose moving the summarizer first and testing the Opus and Sonnet candidates afterward.